# Exercises: diagnosing a Java service traced with the Anthropic SDK

A library catalog service calls Claude with the Anthropic Java SDK and uses OpenTelemetry. Recall two terms: the *tracer provider* creates spans and passes them to an exporter, and the *propagator* writes tracing headers on outgoing requests.

**Exercise 1.** No SDK spans appear at all. What do you check first?

*Solution.* Verify that the tracer provider is registered ahead of the first call, that the SDK is installed as the tracing setup requires, and that `ANTHROPIC_OPEN_TELEMETRY` isn't set to `false`.

**Exercise 2.** The provider is registered, yet the Java SDK sends it nothing. Which dependency is suspect?

*Solution.* Another dependency sets `opentelemetry-api` below 1.57.0. Upgrade it to 1.57.0 or later. The same cause explains trace context that fails to reach the API from Java.

**Exercise 3.** Requests lack a `traceparent` header.

*Solution.* The SDK writes that header with the application's propagator, so register the W3C trace context propagator. In the opposite case, where HTTP client instrumentation already sends the headers, set `ANTHROPIC_OPEN_TELEMETRY_PROPAGATION=false`; spans are still emitted. C# is the one SDK without this option.

**Exercise 4.** The team wants trace context sent to Claude without baggage, the key-value pairs in the W3C `baggage` header.

*Solution.* Register only the W3C trace context propagator. Baggage goes out with each request whenever the propagator writes it.

**Exercise 5.** Later, the team sets `user.id` baggage and sees nothing on the API spans.

*Solution.* Add the W3C baggage propagator, which all SDKs but C# require. TypeScript also requires a context manager. The attribute stays missing if the ID contains an email address, or if the organization has a HIPAA or FERPA data-handling restriction with Anthropic.